An infrastructure engineer already has her own code for preparing directories and executing tools for managed-agents sessions in a self-hosted environment. All she lacks is something that fetches the next job and hands it over.

That narrow role belongs to the `WorkPoller` in the Anthropic TypeScript SDK, created with the beta call `client.beta.environments.work.poller(...)`. It does polling only: it claims work items and yields each one to a `for await` loop.

```ts
for await (const work of client.beta.environments.work.poller({
  environmentId: process.env.ANTHROPIC_ENVIRONMENT_ID!,
  environmentKey: process.env.ANTHROPIC_ENVIRONMENT_KEY!,
})) {
  if (work.data.type !== 'session') continue;
  await serveSession(work.data.id); // her own function
}
```

The poller stops the item when the loop body returns, so she awaits all of the item's work inside the body. Setting up the workdir and skills, running tools and keeping the item alive are jobs of the full worker, `client.beta.environments.work.worker({ ... })`.